**One pair of shapes for most tool activity**

Code that reads Claude Enterprise local session transcripts from the Compliance API needs no separate branch for MCP tools or for most server tools, since their calls and results are normalized. A call has `id`, `name`, `truncated` and its arguments in `input`, which arrives as a JSON-encoded string. A result has `tool_use_id`, `name`, `is_error`, `truncated` and a `content` array of `text` entries. These are the `tool_use` and `tool_result` blocks. Prose arrives as a `text` block with `text` and `truncated`, and anything else is replaced by `[<block type> content not shown]`.